A clinical coder has inherited a spreadsheet of old codes. He needs to learn what each one means, whether it is still in use, and how the entries relate to each other. The SNOMED CT Terminology connector for Claude covers these jobs for SNOMED CT, a clinical terminology used in electronic health records. It is used to look up concepts by code or by name, and to validate that a code exists and is active. It can test subsumption, meaning whether one concept falls under another. It also navigates the hierarchy by ancestors, children and descendants. With the connector added, the coder can ask Claude to look up and validate each code and then trace where it sits.